**What `agent.*` events should I expect on Bedrock?**

*I thought the agent in a Managed Agents session only produced messages and tool calls. Is that the whole list on Amazon Bedrock?*

The list is longer. The beta List Events endpoint on Amazon Bedrock recognizes eleven agent event types:

- `agent.message` and `agent.thinking`
- `agent.tool_use` and `agent.tool_result`
- `agent.custom_tool_use`
- `agent.mcp_tool_use`, `agent.mcp_tool_result` and `agent.mcp_elicitation`
- `agent.thread_message_received`, `agent.thread_message_sent` and `agent.thread_context_compacted`

Each string is what appears in an event's `type` field, and each can go in the `types[]` query filter. The exception is `agent.mcp_elicitation`: if the service lacks MCP elicitation support, naming it in the filter produces a 400 error, and you should resend the request without it.